Two kinds of context feed a student's preparation for in-class questioning on a case. One is what the student brings at the time, which may be a reading list, casebook pages, the text of the case or just its name. The other is stored information on current classes, professors and learning style, kept in `~/.claude/plugins/config/claude-for-legal/law-student/CLAUDE.md`. The skill that reads that file and joins the two is cold-call-prep, part of the Law Student plugin in Anthropic's GitHub repository anthropics/claude-for-legal.